**Does updating Claude Tag Bundle repositories merge with what's there or overwrite it? And if I omit the read-only list, is it wiped?**

It overwrites, one list at a time. A Bundle has a write access list (`repositories`) and a read-only list (`read_only_repositories`). An update through the Claude Tag API (beta, Claude Enterprise organizations only) replaces each list that you send and keeps the other, so omitting the read-only list leaves it as it was.

The risk lies in the list you do send: every repository left out of it is removed. That includes one that somebody added in claude.ai after you read the list, since your request wouldn't contain it.